Cached reads on a wine-pairing assistant sink to zero on some follow-up questions. The developer's habit is to reread the prompt-building code each time, and half of those searches turn up nothing.

Cache diagnostics on the Messages API shows when that search is worthwhile. Send the prior response's `id` as `diagnostics.previous_message_id`, then read the result next to `usage.cache_read_input_tokens`. For a turn with a real previous `id` and low or zero reads:

| `diagnostics` | Reading |
| --- | --- |
| `cache_miss_reason` of a `*_changed` type | The request changed. Fix the cause that `type` names. |
| `null` | The requests match, but no cache entry was there to read. |

The four changed types are `model_changed`, `system_changed`, `tools_changed` and `messages_changed`. In the `null` row the entry had expired or the prompt is under the minimum cacheable length, so hunting for an edit between the two requests will not help.